**"Allow access to the MCP connector" also applies to Claude Managed Agents**

**Allow access to the MCP connector** is named after the beta MCP connector, and its effect extends to Claude Managed Agents as well. In Managed Agents, Model Context Protocol (MCP) servers are declared on the agent, and each session supplies credentials by referencing a vault. While an organization admin has this Claude Console setting turned off, sessions can't use MCP servers. The setting is on by default and is found on the **Capabilities** page.